**My worker pool wakes up, sends 20 Claude API calls in parallel, then sleeps. Some fail with rate limit errors even though 20 is nowhere near our RPM. Bug?**

Probably not a bug. RPM means requests per minute, but the Claude API may enforce a limit over a shorter interval than the one in its name. A rate of 60 RPM, for instance, might be enforced as 1 request per second. Under that kind of enforcement, 20 simultaneous calls can exceed the limit even though the minute's total stays low, and short bursts like yours can trigger rate limit errors. Have the pool space its calls out over time instead of releasing them all at wake-up.